The glossary file was there last week. A developer of a film-subtitling tool uploaded it to Claude Platform himself, and now a listing from `ant`, Anthropic's command-line tool for the Claude API, doesn't include it. He is about to upload a second copy.

A quick check should come first. When an agent, session or file that you created seems to vanish, the usual cause is a login token scoped to a different workspace than the one that created it. A token from `ant auth login` is bound to at most one workspace, and the API shows only that workspace's resources.

```sh
ant auth status
```

The output shows the active workspace. If it differs from the one used for the upload, he logs in under a separate named profile (a saved login) with `ant auth login --profile <name>`, picks the original workspace in the browser, and lists again.